An operations lead is drafting AI training for a logistics firm and has sketched a separate skills checklist for each team, because the teams seem to use AI so differently. The checklists keep overlapping, and she wonders whether one would do. The AI Fluency Framework, taught in the Claude Academy course "AI Fluency: Framework and Foundations", supports a single foundation. It names three major ways of interacting with AI: Automation, Augmentation, and Agency. Its four competencies apply across all three: Delegation (deciding what to do with AI versus independently), Description (communicating effectively with AI), Discernment (evaluating AI outputs and behaviors), and Diligence (ensuring responsible AI collaboration). She can build the training around those four competencies and have each team practice them in whichever of the three ways it works with AI.